**Measuring an MCP tool's latency and error rate**

To find out how fast an MCP tool responds, and how often it fails, under repeated concurrent calls, you can run the test from the MCP Inspector web client. It sends the calls over the current tab's connection, using either the chosen tool or a pasted scenario, and then reports latency and error rate. The panel opens from the **Load test** button, located next to **Execute Tool** in the Tools tab.